An engineering manager wants to move one analyst to the higher seat type today, ten days into the month, and worries that the company will pay the full higher price on top of what it already paid for her seat.

On a Claude Team plan purchased directly on the web, this move is a seat upgrade from Standard to Premium, and an owner of the organization makes it. Anthropic treats a mid-cycle upgrade the same way as adding members: the organization gets a seat change invoice immediately instead of seeing the cost on the next renewal. The invoice charges the price difference between the Standard and Premium seat, prorated for the remainder of the billing cycle. The company does not pay a full Premium price a second time. The manager should tell accounting to expect this extra invoice right after the upgrade.